**Edited three files across the project. One command to push them all?**

*An agent, an environment and a deployment, all applied before. I'd rather not run it three times.*

One run is enough:

```bash
ant apply
```

Given no arguments, the `ant` CLI's `ant apply` reconciles every file tracked in `claude-lock.json`, the lockfile that records which Claude API resource each file created. Your three files are already in it, so all three edits appear in the same plan.

At a terminal, the command does one extra thing. It lists resource files under the lockfile's directory that aren't tracked yet and offers to add them. That offer depends on having a terminal: in CI, a bare `ant apply --yes` skips a newly added file, so name the directory there with `ant apply --yes .`.